**Q: `StartLiveTranscription()` in the Windows Zoom Meeting SDK isn't succeeding for me. How should I read what it returns?**

It returns an `SDKError`, and the Zoom plugin's Windows Meeting SDK captions guide interprets four results. `SDKERR_SUCCESS` means transcription started. `SDKERR_NO_PERMISSION` means host rights are needed or the feature is disabled. `SDKERR_WRONG_USAGE` means the feature is not available in this meeting, and `SDKERR_SERVICE_FAILED` means the service failed to start. The guide's example, where `g_captionController` is the meeting's `IClosedCaptionController*`, prints any other code as a generic error.

```cpp
SDKError err = g_captionController->StartLiveTranscription();
switch (err) {
    case SDKERR_SUCCESS:
        std::cout << "Transcription started" << std::endl;
        break;
    case SDKERR_NO_PERMISSION:
        std::cerr << "No permission (need host or feature disabled)" << std::endl;
        break;
    case SDKERR_WRONG_USAGE:
        std::cerr << "Feature not available in this meeting" << std::endl;
        break;
    case SDKERR_SERVICE_FAILED:
        std::cerr << "Service failed to start" << std::endl;
        break;
    default:
        std::cerr << "Error: " << err << std::endl;
}
```